**Port-in-use error while signing in to a managed MCP server in Claude Desktop. Which port, and what's the fix?**

It is the OAuth callback port, where Claude Desktop receives the result of the browser sign-in. The default is `53280`, as in the redirect URI `http://127.0.0.1:53280/callback`, and the error means some other process on the device is holding it. If the entry sets a different port with `oauth.callbackPort`, check that one. Free the port, then sign in to the server again. In Claude Desktop 20.24353.0 or later, when clients register themselves and `53280` is in use or reserved by Windows, Claude Desktop registers its own client with another port.